**There are several IDs in a Claude user profile webhook event and I keep mixing them up. Which is which?**

Take this event from organization webhooks (Claude API beta; delivery of user profile events isn't live):

```json
{
  "type": "event",
  "id": "whe_4f2a9c1e7b3d5a8f0e6c2b9d1a7f3e5c",
  "created_at": "2026-10-15T17:02:41Z",
  "data": {
    "type": "user_profile.enforcement_action_opened",
    "id": "uprof_011CZkZCu8hGbp5mYRQgUmz9",
    "enforcement_action_id": "enac_011CZkZEq4TnWb7xLfRgPm2v",
    "organization_id": "org_011CZkZBj9RsYd3wNcHvKq6t"
  }
}
```

The outer `id` (`whe_...`) names the event itself. Inside `data`, `id` (`uprof_...`) is the user profile, `enforcement_action_id` is the restriction or ban and starts with `enac_`, and `organization_id` is your organization. `data.type` holds the event type.

The payload stops at identifiers. It includes neither the profile object nor the action object, so details such as the reason have to come from retrieving the profile.